After moving his pilot team toward a wider rollout, Rashid left the old shared key in the configuration and added new sign-in settings beside it. Now he is unsure which one the app actually uses.

Claude Desktop on 3P resolves this with a fixed order when more than one Amazon Bedrock credential is configured. It uses the first one present from this list:

1. identity provider sign-in
2. in-app AWS sign-in
3. named profile
4. credential helper
5. bearer token

In Rashid's case, the new in-app AWS sign-in settings win over the bearer token, which comes last. To remove the ambiguity, he can set `inferenceCredentialKind` explicitly so that the choice of credential is stated in the configuration.